**Q: New to Claude Code plugins here. If I run Receipts, do my full session transcripts get uploaded somewhere so the report can be written?**

Not according to the Receipts listing in the Claude plugin marketplace. The listing says that the mining, meaning the work of reading your `~/.claude/projects` transcripts and checking them against git history, happens locally on your machine. What gets sent in order to write the report is only a small aggregate summary, and the listing spells out its contents as counts and project names. In the listing's words, "only counts and project names are sent to write it up." Note that project names are part of that summary, so they do leave the local mining step when Receipts writes your Claude Code impact report.